**The agent carried on as if no decision had been made**

An operator decides that an agent should stop one task and start another, and the application passes that along immediately after a batch of tool results. Claude Opus 5.6 proceeds as though it never saw the note. Text like this, whether a decision or a handoff note, can be ignored when it sits in a system message directly following tool results. Open the system message with one line introducing what comes next.